Age, education, race and sex are the four characteristics by which answers drawn from The Economist's Trump tracker can be broken down in Claude, according to a plugin listing in the Claude marketplace. Someone asking about President Trump's popularity could, for example, request the answer split by education or by age. The plugin that lists these breakdowns is The Economist - Graphs.